**`allowDangerouslySkipPermissions` option**

`allowDangerouslySkipPermissions` is a boolean in the `Options` object of the TypeScript Agent SDK's `query()` function, with a default of `false`. It is required when a session started in some other permission mode and you want to move it to `bypassPermissions` mode through `setPermissionMode()`.

```typescript
import { query } from "@anthropic-ai/claude-agent-sdk";

for await (const message of query({
  prompt: "Hello",
  options: { allowDangerouslySkipPermissions: true },
})) {
  console.log(message);
}
```